An IT administrator at a design agency hears the same request from several teams: they want one Claude that everybody can call on as a shared teammate, with access decided centrally. She doesn't want each person wiring up a separate setup. Claude Tag is the integration on Claude Code's list that matches. It runs `@Claude` as the organization's shared identity, and administrators configure what it has access to. That gives the teams shared access under a single identity while she controls its reach. The condition to check first is the agency's plan, since Claude Tag is available on Team and Enterprise plans. If the agency is on one of those, she configures the access as admin and colleagues work with the shared `@Claude`.